**CLAUDE.md inheritance across directories**

CLAUDE.md files, which hold persistent instructions for Claude Code, are read from the working directory and from the directories above it. Files nested below the working directory are handled differently: Claude discovers them as it works with files in those locations. A nested CLAUDE.md is subject to a per-file size limit, and when the file exceeds it, Claude receives only the start of the file.